**Replacing a weekly reminder to ask again**

Every Friday a calendar alert tells Ravi, an engineering manager, to request the team digest. He also keeps a browser tab open on one pull request so he can react when it changes.

Claude Tag, Claude inside Slack, supports scheduling and long-running work that covers both chores. A task can run on a schedule, which is called a routine. A task can also follow a pull request and act when it changes, or keep going across many turns in one thread.

Ravi sets up a routine for the digest and has Claude follow the pull request. Access does not shift when no human types the request. The same channel access, meaning the connections an admin set for that channel, applies whether a person or a schedule started the work.